**AES-256-GCM encryption of the MCP Inspector's secrets file**

AES-256-GCM is the cipher the MCP Inspector applies to its file secret store, but only when you opt in by supplying a key. The passphrase is stretched with scrypt, using a random salt that is regenerated each time the file is written. The key should be generated, not picked by hand:

```bash
(umask 077 && openssl rand -base64 32 > ~/.config/mcp-inspector/secret-key)
```

Store that key apart from the secrets file, from backups of the secrets file, and from any repository.